A QA tester suspects that an MCP server sometimes emits event data in the wrong shape, and he has begun writing his own checker with retry and duplicate-filtering code.

`mcpdo events/stream`, from the experimental MCP Inspector connection client, already covers that:

```bash
mcpdo @my-server events/stream incident.created
```

On each `event` line, the payload is marked against the event type's schema as `valid`, as `invalid` together with a `payloadError`, or as `unchecked`. Payload validation, reconnecting from the last cursor and removing duplicates by `eventId` all come from the subscription engine shared with the Inspector TUI and web client. Payloads are treated as untrusted and are only ever printed as JSON. The command works on a modern connection (2026-07-28 protocol or later) to a server that advertises the MCP Events extension.